**Silencing and checking the audio of a screen share**

A screen share in the Zoom Video SDK for Web can carry system or tab audio, and an app may want to silence that audio, bring it back, or find out its present status. Each need has its own call on the media stream (`stream`). Silencing is done with `await stream.muteShareAudio()`, restoring with `await stream.unmuteShareAudio()`, and the status is read with `stream.getShareAudioStatus()`. All three are documented by the Zoom plugin in the anthropics/knowledge-work-plugins repository.

```javascript
await stream.muteShareAudio();
await stream.unmuteShareAudio();
const audioStatus = stream.getShareAudioStatus();
```